**Telling a session whether a pending tool call may proceed**

Your application's verdict on a waiting tool call reaches a Claude Managed Agents (beta) session as an ordinary event. It needs two values: the ID of the tool call's event and the word `"allow"` or `"deny"`. In Python, those go into `tool_use_id` and `result`:

```python
confirmation = {
    "type": "user.tool_confirmation",
    "tool_use_id": event_id,
    "result": "allow",
}
client.beta.sessions.events.send(session.id, events=[confirmation])
```

C# and Go name the fields `ToolUseID` and `Result`, Java uses `toolUseId`, and PHP uses `toolUseID`. The event type that carries the verdict is `user.tool_confirmation`.